Sofia builds a writing tool for novelists in C#. She wants to try two newer Claude models, and she also wants something better than her hand-written check that catches a declined request and sends it again. Her project references version 0.8.0 of the Claude library for Amazon Bedrock.

Version 0.9.0 of the Anthropic C# SDK's Anthropic.Bedrock package, released on 2026-06-09, added support for the models `claude-mythos-5` and `claude-fable-5`, with support for server-side fallbacks on refusal. A refusal is a request that the model declines, and server-side means that the fallback happens at the API provider instead of in her application. Not every API provider supports server-side fallbacks, and for those that do not, the same release added a client-side fallbacks middleware. Sofia needs Anthropic.Bedrock 0.9.0 or later to get these additions.